**Upgrade checklist: moving the Anthropic CLI from 1.24.0 to 1.42.0**

This checklist covers selected changes that a user of `ant`, the Anthropic CLI, passes when upgrading from 1.24.0 (2026-08-18) to 1.42.0 (2026-10-15). Review each item that touches your scripts.

- [ ] **Files and skills.** On 2026-08-19, version 1.25.0 recorded the Files API and the Skills API as generally available (GA). On 2026-08-27, version 1.28.0 moved the beta files and skills namespaces to the GA shapes and removed their dated beta header pins. Retest anything that still calls the beta namespaces.
- [ ] **Toolsets.** The computer use and browser use toolsets also arrived in 1.25.0.
- [ ] **Web fetch tool.** Error handling should account for `content_too_large`, a code added in 1.32.0 (2026-09-10). The tool gained `url_sources` five days later, in 1.33.0 (2026-09-15).
- [ ] **Spend limits.** An endpoint that lists spend limits was added in 1.38.0 (2026-09-30). Version 1.41.0 (2026-10-14) then added the error `organization_type_not_supported` to spend limit lists, so listing code has a new case to cover.
- [ ] **Cloud platform.** Claude Platform on Google Cloud became supported in 1.39.0 (2026-10-07).
- [ ] **Telemetry destinations.** Version 1.41.0 added them to the Admin API, along with an endpoint for testing a destination. Support outside beta lies past this upgrade, in 2.21.0 (2026-12-16).
- [ ] **Messages.** The target release, 1.42.0, added the `speed` parameter and the `usage.speed` field. Code that copies or logs the `usage` object can include the new field.